**Reading the response after archiving a deployment**

Code that archives a Claude Managed Agents deployment (a configured instance of an agent) should expect status 200 on success and parse the JSON body as a deployment object, with fields such as `id`, `name` and `status`. The type of that body is `BetaManagedAgentsDeployment`, and the call that yields it is the Claude API's beta Archive Deployment endpoint, `POST /v1/deployments/{deployment_id}/archive`.